**Evidence for office deliverables, and who marked it**

An events agency is building a Claude assistant that drafts client proposals and planning documents. Its developer wants measurements on finished professional work, not on code, and he wants to know how quality was judged.

The relevant benchmark in Anthropic's cost-optimization guide for Claude Platform is GDPval, from OpenAI's 2025 paper "GDPval: Evaluating AI Model Performance on Real-World Economically Valuable Tasks." It grades knowledge-work deliverables against a rubric for each task. Anthropic ran 210 tasks of the released gold set on August 2, 2026, with a single attempt per task.

A Claude model served as the grader, so the absolute scores may not line up with published GDPval results. The developer should avoid placing the two sets of scores in one ranking, and should test any promising setting on the agency's own proposals.